**I'm building an alert router for failed Claude Managed Agents deployment runs. What values should my switch statement handle?**

Branch on the run's `error.type`, which explains why session creation was rejected. In scheduled deployments (beta, header `managed-agents-2026-04-01`), every trigger attempt writes a deployment run record, and failed ones carry an `error`. Its types include `environment_archived_error`, `agent_archived_error`, `vault_not_found_error`, `vault_archived_error`, `session_rate_limited_error` and `unknown_error`. Keep a default branch, because that list isn't complete: a run that can't have async tools fails with `session_creation_rejected_error`. With the Python SDK:

```python
for run in client.beta.deployment_runs.list(deployment_id=deployment.id, has_error=True):
    print(run.created_at, run.error.type, run.error.message)
```